**Default branch for an unknown product value: throw, drop, or keep?**

*Experienced with ETL, new to the Compliance API session endpoints.*

Keep it. Session objects in the Claude Enterprise Compliance API carry `product_surface`, which identifies the product a session came from, and new product surfaces can ship after you write your handler. Pass unrecognized values through unchanged, and ignore fields you don't expect. In Python:

```python
LABELS = {"cowork": "Cowork", "claude_code": "Claude Code"}

surface = session["product_surface"]
label = LABELS.get(surface, surface)
```

Here an unmapped value is stored as received, and `null` (product not recorded on a local session) stays `None`. If you validate against a schema, allow extra properties so that an added field does not stop the import.